**Q —** Do I have to activate a profile before I can read or edit it in the `ant` CLI? Switching back and forth for a small change feels clumsy.

**A —** You don't need to switch. Add `--profile` with the profile's name, and `ant profile get` or `ant profile set` acts on that profile:

```bash
ant profile get --profile other-ws
ant profile set workspace_id wrkspc_01... --profile other-ws
```

Both commands target `other-ws`. A command that names no profile uses the active one, which is `default` until you make another profile active. After a `workspace_id` edit like the one above, existing credentials remain bound to their original Claude Console workspace until you run `ant auth login` again under `other-ws`.